**Why the Quality Register exists and how it states its limits**

Claude for Manufacturing is a plugin in the anthropics/claude-plugins-official GitHub repository. It is a reference implementation, not actively maintained, and provided as is. One of its two live dashboards is the Quality Register, a page that is published to the Claude artifact store and updated in place on later runs.

The register solves a visibility problem. A skill run that writes up a nonconformance (an NCR) or works on an 8D knows about that one NCR only, while a list of open corrective actions needs all the others too. Every NCR or 8D run therefore writes its own row to the `ncrs` collection and then rebuilds the page from every row that the collection holds.

Only NCRs run through the plugin get a row, so the page always begins with a banner:

> *Tracks NCRs run through this plugin since [date of the oldest record]. Not your full quality library.*

Without this sentence, a manager who reads "3 open" would assume that the figure covers everything. The start date is never dropped from it. On a fallback run, when there is no register from which to read the oldest record, the date slot reads "since [date unknown: the register was not reachable this run]". The sentence keeps its shape, so the reader always learns that a start date exists and either what it is or why it is missing.

One optional check addresses the gap directly. Where the M365 quality library is readable in the run, a read-only check may list NCRs that appear in the library but have no row in the register. They go in a separate list titled "In the library, not in this register", and nothing is written to the library.